**Comparison: Stream Processing and Search Skills in MongoDB (Self-Managed MCP)**

The Claude marketplace plugin MongoDB (Self-Managed MCP) is described in its listing as a way to explore data, manage collections, optimize queries, and generate reliable code with MongoDB best practices. It consists of a MongoDB component that runs on the user's computer and seven skills. Two of the seven name Atlas features in their descriptions, and they serve different ends.

| | mongodb-atlas-stream-processing | mongodb-search-and-ai |
|---|---|---|
| Subject | MongoDB Atlas Stream Processing (ASP) | Atlas Search, Vector Search and Hybrid Search |
| Role | Manages ASP workflows | Guides users through implementing and optimizing search solutions |
| Coverage | Workspace provisioning, data source/sink connections, processor lifecycle operations, debugging diagnostics, tier sizing | Full-text search (Atlas Search), semantic search (Vector Search), Hybrid Search |

The verbs in the two descriptions differ. The stream processing skill "manages" and "handles" operational tasks, from provisioning a workspace to sizing a tier. The search skill "guides" a user who needs to build search functionality, covering both initial implementation and optimization.

A request to connect a data source and sink, or to debug a processor, falls to mongodb-atlas-stream-processing. A request to add semantic search to an application falls to mongodb-search-and-ai.

The five remaining skills in the plugin are mongodb-connection, mongodb-mcp-setup, mongodb-natural-language-querying, mongodb-query-optimizer and mongodb-schema-design.